A web agency developer has a helper agent that checks links, and he never wants it in the foreground. He also needs a quick way to stop such helpers, and he would like the add-on he shares with teammates to arrive already configured.

Claude Code 2.1.49 added all three pieces. An agent definition can include this line to always run as a background task:

```
background: true
```

To kill background agents, the release added the Ctrl+F keybinding. It uses two-press confirmation, so he presses it twice.

For the shared add-on, version 2.1.49 let plugins ship a `settings.json` file for default configuration. He puts his defaults in that file inside the plugin, and they travel with the plugin to his teammates.